To give an agent in Claude Managed Agents access to an MCP server that needs credentials, a developer handles the server and the credentials at different levels. Credential injection happens at the session and is vault-based, a vault being the credential holder in this product. The declaration of the server itself belongs on the agent. The feature that works this way is the MCP connector.